# Traditional and Agentic SDLC Compared

The software development lifecycle (SDLC) is the series of stages that takes software from planning through release and iteration. Anthropic's 2026 Agentic Coding Trends Report compares the lifecycle before and after agentic coding tools. It gives a traditional cycle weeks to months and an agentic cycle hours to days.

| Stage | Traditional SDLC | Agentic SDLC |
|---|---|---|
| 1 | Requirements and planning (days to weeks) | Express intent (minutes) |
| 2 | System design (weeks) | Agent understands (seconds) |
| 3 | Implementation and coding (weeks to months) | Agent implements (minutes) |
| 4 | Testing and QA (days to weeks) | Agent tests and documents (minutes) |
| 5 | Code review (days) | Human review (minutes to hours) |
| 6 | Deploy and release (days) | Deploy and ship (minutes) |
| 7 | Monitoring and observability (ongoing) | Monitoring and observability (continuous) |
| 8 | Feedback and iteration (continuous) | Learn and iterate (ongoing) |

Both columns have eight stages, and the report states that the traditional stages remain. It credits three things with collapsing cycle time from weeks to hours: agent-driven implementation, automated testing and inline documentation. Monitoring, it adds, feeds directly back into rapid iteration.

Beyond durations, the report names four key differences in how the work is done.

| Traditional SDLC | Agentic SDLC |
|---|---|
| Sequential handoffs | Fluid agent flow |
| Human codes everything | Human guides, agent executes |
| Docs as afterthought | Docs generated inline |
| Manual incident response | Agent-assisted remediation |

The longest traditional stage, implementation and coding, takes weeks to months, and its agentic counterpart takes minutes. In the agentic column, human review is the one stage with a listed duration that can extend to hours.